A Zoom Probe SDK final report typically includes three things: the network diagnostic result, basic info entries and supported feature entries. Field names may vary by version, with `basicInfo` vs `basicInfoEntries` and `supportedFeatures` vs `featureEntries` as the pairs to watch. For that reason, the probe-sdk skill in the Zoom plugin for Claude recommends version-aware adapters.